A skeptical colleague is reviewing a pull request for a build-failure triage agent. The change prompts Claude to report in after a silent stretch, and the reviewer's comment reads: "Does this help, and what does it add to the bill?"

Anthropic measured the pattern on Claude Opus 5.5. With the reminder, the share of coding tasks containing a long silent stretch dropped by roughly half, and there was no measurable change in cost. That result is for Claude Opus 5.5 on coding tasks.

The reminder is a turn-scoped system message on the Claude API, a system entry with `"clear_at": "next_user_message"` that lasts until the next user message. It is appended after tool results once several steps have shown the user nothing. Anthropic's Python example sends the betas `thinking-display-updates-2026-08-18` and `mid-conversation-system-clear-at-2026-08-21`, waits five silent steps, and caps reminders at three.